Two problems come from parsing request bodies on `/mcp` in a TypeScript server that transfers files with Claude through the experimental MCP files extension. The default Express JSON parser rejects calls larger than 100 KiB, and a call that it can't read may be logged by Express together with the upload's `requestState`. Lazy authentication is the one reason to run a parser there. Otherwise, create the app with a plain `const app = express();` and avoid both `express.json()` and `createMcpExpressApp()`, which adds that parser for you.